# Decision guide: where to look for usage in Claude for Government

A Claude for Government tenant contains organizations, and usage can be viewed for one organization or across the tenant. The December 2026 releases added several views.

**You want one organization split by member, product, or model.** Open the **Breakdown** tab on that organization's **Analytics** page. Release 2026.12.16.1 introduced it in beta. It reports usage and estimated spend, and each view covers 31 days at most.

**You want to see how quickly an organization is adding people.** Release 2026.12.07.1 put a **New members** count and a daily chart on the organization's Analytics page. To see the individuals, use the **Users** page, which gained a **Joined** date for each member and a **Newest** sort in the same release.

**You want to compare by member or by day at the tenant level.** Use the tenant portal's **Analytics** page. Release 2026.12.16.1 added usage and estimated spend by member and by day, for ranges of up to 31 days, and changed the page to display a single table that you pick under **Group by**. A new organization selection applies only after you click **Apply**, and the selector stopped offering a one-step way to select all of a billing account's organizations.

**You want token counts.** The tenant portal's Analytics tables received **Input tokens** and **Output tokens** columns in 2026.12.11.1.

**You want a script to fetch the numbers.** Choose tenant usage keys, added in beta in 2026.12.16.1. With one, a script calls the Analytics API and reads usage and estimated cost across the tenant's organizations, either as one total or by organization. The **Tenant usage keys** setting must be on, and it is off by default.